Marketplace Success is the second group of principles in the best practices summary of `marketplace-considerations.md`, which belongs to the command-development skill of the plugin-dev plugin in the anthropics/claude-plugins-official repository. It lists five qualities for Claude Code slash commands offered through marketplaces, numbered in this order: Discoverable, Professional, Reliable, Maintainable and User-focused.